**What screenshots and page text add to a browser agent's bill**

Each screenshot or zoom image that an application sends back to Claude in a tool result is charged as image input. Returned text also uses tokens, whether it is an accessibility tree, the text of a page, or entries from the console or network. In the Claude API these charges make up the additional token consumption of the browser use tool, and they come on top of the overhead of declaring `browser_toolset_20260801` and its member tools.